**Questions and answers about `fhir-developer-skill`**

**Where is it, and how mature is it?** The file is `plugins/healthcare/skills/fhir-developer/SKILL.md` in Anthropic's repository anthropics/healthcare. It belongs to Claude for Healthcare, an experimental plugin offered as-is for evaluation against test/sandbox systems, which is neither validated for clinical use nor a medical device.

**What jobs is it for?** It guides FHIR API development: REST endpoints (Patient, Observation, Encounter, Condition, MedicationRequest), resource validation with proper HTTP status codes and error responses, SMART on FHIR authorization and OAuth scopes, and Bundles, transactions, batch operations or search pagination.

**A valid token lacks a needed scope. Is that 401?** No. The skill assigns that case `403 Forbidden`. `401 Unauthorized` covers missing, expired, revoked or malformed tokens (RFC 6750).

**What does a validation error look like?** In the `POST /Observation` pattern, shown in Python/FastAPI and TypeScript/Express, it is a 422 of content type `application/fhir+json`. The body is an OperationOutcome, an error resource whose `issue` list holds `severity`, `code` and `diagnostics`. The Express check for a missing status reads:

```typescript
if (!req.body.status) {
  return res.status(422).contentType('application/fhir+json')
    .json(operationOutcome('error', 'required', 'Observation.status is required'));
}
```

A status outside the valid set keeps severity "error" and uses the issue code "value".

**Which statuses can a Condition have?** `clinicalStatus` takes `active | recurrence | relapse | inactive | remission | resolved`. `verificationStatus` takes `unconfirmed | provisional | differential | confirmed | refuted | entered-in-error`.

**Should a Pydantic v2 model use `const=True`?** The skill says to use `Literal` instead, as in `resourceType: Literal["Patient"] = "Patient"` and `gender: Literal["male", "female", "other", "unknown"] | None = None`.